**Is turning on `skills.store` reversible? We just need to know whether it affects going back to 0.18.0 of self-hosted Claude Managed Agents.**

It does affect going back. The `skills.store` setting keeps skills in a bucket. After your servers run with it, release 0.18.0 and earlier releases don't start on your database.

So wait. Upgrade to 0.20.0 without `skills.store`, run it until you're sure that you'll keep it, and only then move skills to a bucket. Dynamic workflows call for similar care: they're on by default in 0.20.0, and after the first run you can roll back only by restoring a backup. Set `workflows.enabled` to `false` for the same waiting period.